**An unexpected response during error recovery**

A game-dialogue generator stores one resumption token per paused turn. It sends a continue request on a message thread and gets an `error_code` starting with `thread_`. While following the thread error steps, it receives a response newer than the one in its records. The developer's code treats that response as a stray duplicate and keeps retrying with the old token.

Under Resumable Messages, the Claude API beta feature that resumes paused turns with a token, that newer response belongs to the turn. The generator handles it as the turn's next response, in the same way as one returned by a successful continue request.

The stored token may need replacing as well. If the newer response paused, its token is the one to use from then on, so the code overwrites the old value and sends the next continue request from this latest paused response.